**Did Claude Code get its read restriction before the one for writes outside working directories?**

Yes. When Anthropic announced `permissions.blockWritesOutsideWorkingDirectories`, Claude Code already had a counterpart for reads. Anthropic's changelog entry put it this way: "Reads already have a matching setting."

The newly announced setting dealt with the write side. It makes Claude Code's Write, Edit, and NotebookEdit tools refuse paths outside your working directories in every permission mode, and it requires Claude Code 2.1.314 or later. Reads were not part of what it added, because the matching setting for them existed at the time of the announcement.